**Why does `build()` blow up on a plain GET request object?**

*This ran on v2 of the Claude Java SDK and now throws `IllegalStateException`:*

```java
HttpRequest request = HttpRequest.builder()
    .method(HttpMethod.GET)
    .build();
```

The builder has no base URL, and the Claude API Java SDK release for API version `2026-10-21` requires one on every `HttpRequest`. In v2, `build()` let the omission pass and returned a request whose `baseUrl()` was `null`. Now it throws instead. Set the URL before you build:

```java
HttpRequest request = HttpRequest.builder()
    .method(HttpMethod.GET)
    .baseUrl("https://api.anthropic.com")
    .build();
```

Apply the same edit wherever you construct an `HttpRequest` yourself. The argument must be a real string, because `baseUrl(String)` no longer accepts `null`.